Computer use, the Claude tool that provides screenshot, mouse and keyboard control (`computer_toolset_20260801`), requires a sandboxed computing environment where Claude can safely work with applications and the web. Five parts make it up. A virtual display renders the desktop, a desktop environment supplies the graphical interface, and applications are what Claude operates. Tool implementations turn Claude's requests into real operations, and an agent loop carries actions to the environment and results back to Claude. The toolset is a client toolset, so every call runs in an environment that the developer controls.